A communications specialist at a nonprofit made an animated explainer of the year's fundraising in Claude and now wants to finish it in the editing software her team already uses. Claude Motion, the beta feature that builds animations from a prompt on Team and Enterprise plans, supports that handoff. An animation can be opened in Adobe, Descript, HeyGen, Higgsfield, invideo, Luma AI, or Runway when the user wants to take it further. If her team works in Descript, she opens it there and continues. A coworker who prefers Canva would have had to wait at launch, because Anthropic's October 8, 2026 announcement listed Canva and Captions as coming soon. She can also simply download the animation from Claude as an MP4 file.